**Tutorial: turning a message thread 400 into a readable hint (Python)**

Message threads (Messages API beta, header `message-threads-2026-08-12`) keep a conversation on the server between turns. When a threaded request uses something that threads don't support, the API usually returns 400 with `thread_unsupported_request`. This function takes the parsed JSON error body and returns advice for a log line.

```python
HINTS = {
    "context_management": "remove the unsupported context management or compaction",
    "cache_control": "use at most 4 cache_control breakpoints",
    "fallbacks": "organization can't use fallbacks with threads; remove fallbacks",
    "hipaa": "HIPAA readiness is enabled; send without thread",
    "inference_hooks": "Inference hooks are on; send without thread",
}

def hint(body):
    error = body["error"]
    details = error.get("details") or {}
    if details.get("error_code") != "thread_unsupported_request":
        return error["message"]
    values = details.get("unsupported") or []
    if values and values[0] in HINTS:
        return HINTS[values[0]]
    return "send the full conversation without thread"
```

The `.get` calls matter. Some 400 errors on requests with `thread` have no `error_code` at all, such as a continue request that lacks `previous_message_id` or one that includes `system` or `tools`. The `unsupported` array is optional too.

The five keys fall into two groups. `context_management`, `cache_control`, and `fallbacks` point at something in the request that can be removed. `hipaa` and `inference_hooks` describe the organization: with HIPAA readiness enabled or Inference hooks turned on, threads are unavailable, and the conversation goes out in full without `thread`.

The last line handles growth in the list. The API can add values, and for one that the client doesn't recognize, the correct response is the full conversation without `thread`.

A hint covers a single cause. When a request meets several unsupported conditions, the error names only one of them.